`state` is the only required argument of the `anthropic_compliance_settings` resource in the Anthropic Terraform provider. Its schema type is Attributes, meaning that it takes nested attributes, and it turns the organization's Compliance API on or off. The off setting carries a warning: activity recording stops, and the events missed as a result can't be recovered.